Order matters if your MCP server's protected resource metadata names more than one authorization server: the first entry is the one Anthropic picks. Put the server that should receive Claude Managed Agents workload authorization grants (agent-identity JWTs, in beta) at the front. Anthropic locates that server's token endpoint by way of the metadata specified by MCP authorization.